A Bloomreach Marketing campaign or scenario that Claude creates or updates remains a draft. Activation in the Bloomreach UI is the step that makes it live, and until then it does not go out. That draft-only rule belongs to the write tools of Loomi Connect, a plugin in the Claude marketplace. Where permitted, those tools additionally handle related Marketing objects, with filters and catalog items given as examples.